`help` and `feedback` are names of terminal-only built-in commands in Claude Code, and in non-interactive sessions these two names aren't reserved. A plugin skill named `help` or `feedback` therefore keeps its bare command there, meaning the form without the plugin prefix. The exception covers only this pair. The name of every other terminal-only built-in, such as `/login`, stays reserved in non-interactive sessions even though the command itself can't run in them.